`versions->list()`, reached through `$client->beta->agents` in the Anthropic PHP SDK (1.0.0+), exposes the version history of a Claude Managed Agents agent. Pass it the agent ID, call `->pagingEachItem()` on what it returns, and loop. Every entry has a `->version` and an `->updatedAt` timestamp.

```php
$history = $client->beta->agents->versions->list($agent->id);
foreach ($history->pagingEachItem() as $entry) {
    echo "{$entry->version} at {$entry->updatedAt->format(DateTimeInterface::ATOM)}\n";
}
```

The history grows because each update that changes the agent creates a new version.